To spare analysts some approval prompts, a developer at a market research firm listed pre-approved tools at the top of a skill file. The next version of her skills-only plugin moved from `contained` to `privileged`.

Those are values of `reach`, the field in the Claude Enterprise Plugins API that summarizes how far a plugin version reaches on members' machines and beyond. A version meets a `privileged` condition when it contains a Markdown file whose frontmatter pre-approves tools through `allowed-tools`. The file can be a skill, a command, or any other Markdown file, so she should search every Markdown file in the package.

Two cases are exempt. An empty `allowed-tools` value does not count, and neither does one listing one or more of `AskUserQuestion`, `TodoWrite`, and `ToolSearch` and nothing else. Adding any other tool to that list meets the condition.